The Claude Cookbook's latency eval for the Claude API is built so that its timings isolate the model. Its tools are simulated, and every call is assigned the same fixed network time. All 154 insurance tasks run three times to reduce nondeterministic variance. Because of this design, the reported waits leave out part of what a production system experiences: real backend services and real networks add latency of their own on top.